Governance of customizations in Claude Enterprise, meaning member-built items such as skills and plugins, comes down to three questions. The first asks what customizations are allowed to do when they run. The second asks who can create them and who can use them. The third asks how they move from the member who built them to everyone else in the organization.